**`query()` and MCP servers that fail to connect (Claude Agent SDK)**

`query()` in the Claude Agent SDK doesn't throw in TypeScript, or raise in Python, when an MCP (Model Context Protocol) server fails to connect. A try/catch or try/except around the message loop therefore won't reveal the problem. Detection comes from the `system` message with subtype `init`, which lists each server's `status`: look for `"failed"` or `"needs-auth"`. A server that is still `"pending"` at that point needs another status check later in the session.